**Q: Two links came up when I looked for model-friendly Claude docs: one ends in `claude_api_primer` and the other in `llms.txt`. How do I choose between them?**

Decide whether you need a guide or an index, because the two Claude Platform resources for AI ingestion are different kinds of document.

- **A guide:** the "API primer for Claude ingestion" (https://platform.claude.com/docs/en/claude_api_primer) is a concise guide to the Claude API, meant to be ingested by Claude.
- **An index:** llms.txt (https://platform.claude.com/llms.txt) is a documentation index optimized for LLMs, that is, large language models.

Pick the primer when you want Claude to read a short API guide. Choose llms.txt when a language model needs an index of the documentation.